**Q: I just want a yes/no question in the form my MCP server shows the user. Do I have to build an enum with two options?**

No, a boolean type exists for this. Forms requested with `elicitation/create`, the MCP request that gathers user input through the client, can contain a `BooleanSchema` property. Specification 2026-07-28 makes `type: "boolean"` mandatory and allows three optional fields: `title`, `description` and `default`.

```json
{
  "type": "boolean",
  "title": "Display Name",
  "description": "Description text",
  "default": false
}
```

The `default` must be an actual boolean, `true` or `false`, while `title` and `description` are strings.